Cache hits in Claude API prompt caching, meaning reads of an already cached prompt prefix, land on the same $0.20 per million tokens (MTok) for five models with different base prices. Claude Fable 5.2 and Claude Mythos 5.2 (limited availability) apply 0.025x to $8 base input. Claude Opus 5.6 and Opus 5.5 apply 0.05x to $4. Claude Sonnet 5 applies the standard 0.1x to $2.